**`ps -u "$(id -un)" -f` when cleaning up a Claude Desktop SSH machine**

This `ps` command is how you find programs that Claude Code left in the background on a Linux or macOS remote machine used by Claude Desktop's SSH sessions. Run it as the user whose programs you are removing:

```bash
ps -u "$(id -un)" -f
```

It is needed because `pgrep -fl "$HOME/.claude/remote/"`, which lists Claude Code and the `server` helper, doesn't show those background programs. End any entries that you recognize as started by Claude Code.